**Getting the finished spreadsheet out of the sandbox with the Python SDK**

Suppose a Claude Managed Agents session was given an outcome (a goal graded against a rubric, currently in beta) that asks for an `.xlsx` workbook. These steps bring that workbook onto your machine.

1. Confirm that grading is over. Either watch the event stream for `span.outcome_evaluation_end` or fetch the session with `GET /v1/sessions/{session_id}` and inspect `outcome_evaluations[].result`. Values of `pending`, `running` or `evaluating` mean the evaluation has not completed.
2. List the session's files. The agent saves deliverables under `/mnt/session/outputs/` in its sandbox, and the Files API returns them when you pass the session ID as `scope_id`. That filter works only with the `managed-agents-2026-04-01` beta header on the list request, so the call goes through `client.beta.files` with `betas` set explicitly.
3. Allow for lag. A file is listed shortly after the agent finishes writing it, which can be a few seconds after the session turns idle. List again after a short pause if it is absent.
4. Download by file ID. A listed file has finished uploading, so no further wait is needed.

```python
import time
from anthropic import Anthropic

client = Anthropic()

session = client.beta.sessions.retrieve(session.id)
for outcome in session.outcome_evaluations:
    print(outcome.outcome_id, outcome.result)

for attempt in range(5):
    files = client.beta.files.list(
        scope_id=session.id, betas=["managed-agents-2026-04-01"]
    )
    books = [f for f in files.data if f.filename.endswith(".xlsx")]
    if books:
        client.files.download(books[0].id).write_to_file("/tmp/model.xlsx")
        break
    time.sleep(2)
```

Here `session` is the session created earlier. The five attempts and the two-second pause are choices made for this example.